A project-management assistant mixes its own tools with tools reached through the MCP connector. Sometimes the developer wants to switch off one custom tool, sometimes one MCP tool, and sometimes everything from a server.

Mid-conversation tool changes in the Claude Messages API handle each case through the `tool` field of a `tool_addition` or `tool_removal` block, placed in a `role: "system"` message. Unless the block defines a tool in the message itself, that field holds one of three references:

- A tool declared in `tools` uses `{"type": "tool_reference", "name": "..."}`.
- A single MCP connector tool uses `mcp_tool_reference` with `server_name` and `name`.
- An entire MCP toolset uses `mcp_toolset_reference` with `server_name`.

The feature is in beta on models that support mid-conversation system messages, such as claude-opus-5-5. It requires the `inline-tools-2026-09-15` or `mid-conversation-tool-changes-2026-07-01` beta header.